**Better workflows for one person and for a team**

Improved day-to-day workflows for himself and for his broader team, plus room to work more creatively and strategically, were the gains one Anthropic employee described from designing and building with Claude. By his own account he "never had the technical chops to be in these conversations," and a year earlier he would have been "pretty surprised" to learn what his job would become. That job was go-to-market product manager at Anthropic, and the employee, quoted in June 2026, was Jared Sires.